Skipping the work of building an MCP client is possible for Claude API users who want to reach MCP servers. Here MCP means Model Context Protocol, the open standard for how applications supply context to large language models. The protocol is one thing, and the feature that makes the connection straight from the Messages API is another. That feature, currently in beta and with support for capabilities such as tool calling, is the MCP connector.